**Which Python `anthropic` release gets me Claude API version 2026-10-21?**

Our service calls Claude through the Python SDK and is still on API version `2023-06-01`. What should we upgrade to?

**Answer:** Upgrade the `anthropic` package to 2.0.0. It is the first Python SDK release that uses Claude API version `2026-10-21`, since an Anthropic SDK sends the API version that was current when its major version shipped. Release the upgrade along with your fixes for the breaking changes. For instance, `2026-10-21` returns a 400 error for Messages requests that include `temperature`, `top_p`, or `top_k`. If you call a Claude model numbered 4.6 or lower on Amazon Bedrock, keep those calls on your current SDK version.